`ForecastInput` is the input struct for the forecast tool, `get_forecast`, in the Go Model Context Protocol (MCP) weather server. It has two fields, `Latitude` and `Longitude`, both of type `float64`. Their `json` tags name the parameters `latitude` and `longitude`, and their `jsonschema` tags describe each one.

```go
type ForecastInput struct {
	Latitude  float64 `json:"latitude" jsonschema:"Latitude of the location"`
	Longitude float64 `json:"longitude" jsonschema:"Longitude of the location"`
}
```